`"summarized"`, as a value of `thinking.display` on Claude Fable 5.2, returns two things: the progress updates the model writes between tool calls and a summarized form of its reasoning. The alternative value `"updates"`, which is in beta and needs the `thinking-display-updates-2026-08-18` header, gives a short summary of each update. Neither value puts anything on screen by itself. The client has to render the `thinking` blocks between tool calls that contain text.